The final integration test in Canopy's `BUILD_PLAN.md`, a file in the archived repository anthropics/riv2025-long-horizon-coding-agent-demo, assigns one feature area to each of scenarios 3 through 12. In order, they cover Kanban board drag and drop (3), epic and child issue management (4), search and filtering (5), the sub-task workflow (6), board column customization (7), comments and the activity log (8), reports and dashboard (9), keyboard navigation (10), data export and import (11), and theme and preference persistence (12). Canopy is the JIRA-like project management app that the file specifies.